**The bar-prep-questions Skill in Anthropic's Law Student Plugin**

Anthropic's claude-for-legal repository on GitHub contains a law-student plugin, and one of its skills, `bar-prep-questions`, produces practice material for the bar exam. It generates MBE questions or essay questions aimed at the student's weak subjects and bar jurisdiction. It also keeps track of what the student gets wrong and returns to recurring patterns. The skill is meant to be used when a student says something like "bar prep", "MBE questions", "practice essay" or "test me for the bar".

A student invokes it as `/law-student:bar-prep-questions`. The argument is either a subject or one of three options: `--mbe`, `--essay` or `--session <n>`. The last of these runs a focused session of N questions and records the results in `study-plan.yaml` under `session_history`.

The targeting depends on two files. First, the skill tells Claude to load the student's practice profile at `~/.claude/plugins/config/claude-for-legal/law-student/CLAUDE.md`, which supplies the bar jurisdiction, the exam format (NextGen, traditional Uniform Bar Exam or state-specific), the weak subjects and the prep course. Second, Claude is to load `~/.claude/plugins/config/claude-for-legal/law-student/study-plan.yaml` if that file exists. The study plan shows which subject is scheduled for the day and which subtopics remain weak.

Feedback follows every answer. The skill instructs Claude to explain why the answer was right or wrong and to track patterns across the misses. When the Uniform Bar Exam (UBE) or majority rule differs from the rule in the student's own jurisdiction, Claude is told to spell out that split explicitly in the answer.